When traffic to Claude in Amazon Bedrock hits a ceiling, first work out whether tokens or requests are the constraint. Too many calls in a minute points to the requests-per-minute (RPM) limit, which AWS enforces on the Bedrock side and which you change by contacting AWS Support. Too many tokens points to the tokens-per-minute (TPM) quota. It begins at 2 million input tokens, and requests up to 5 million input and 500,000 output need no additional Anthropic approval.